# Timeline: Anthropic TypeScript SDK releases from 2026-09-22 to 2026-09-30

Four versions of the Anthropic TypeScript SDK shipped in the last nine days of September 2026.

**2026-09-22, version 0.128.0.** The SDK gained support for the `claude-opus-5-5` model. Inline tool definitions and MCP (Model Context Protocol) tool-list pinning (beta) came with it.

**2026-09-28, version 0.129.0.** A second model, `claude-sonnet-5-5`, was added. Cache diagnostics became generally available (GA), exposed as `diagnostics` on both `Message` and `MessageCreateParams`. The release included a new thinking type, `between_tools`, and a new `ClientToolUnion` type for tools that the client executes. For Managed Agents, the filter on the events list received typed event type values.

**2026-09-30, version 0.130.0.** Changes fell into three groups.

- *Organizations.* The Organization API endpoints went GA. The Admin API took on analytics, spend limits, and RBAC (role-based access control) groups and roles for Claude Enterprise, along with usage and cost reports per user, Plugins and Plugin Marketplaces. Removing a plugin's org-wide installation setting became possible.
- *Managed Agents.* Session idle events acquired `stop_details` and a refusal stop reason, and session errors acquired repository error types.
- *MCP tunnels (beta).* Tunnel gained `transport`, a read-only object, and the create response began returning the one-time relay `token`.

**2026-09-30, version 0.131.0.** The second release of the day had a single feature, the list spend limits endpoint. Spend limits themselves had entered the Admin API in 0.130.0, so an application that lists them needs the later of the two versions.